**When code is cheap, validation becomes the constraint: the Deepgram case**

Anthropic's case study of Deepgram, a company that builds speech-to-text and text-to-speech models, describes what happened to engineering work once most of a team's code could come from Claude. On Deepgram's restaurant and drive-thru team, its most productive group, about 95% of the code was Claude-written, and the study notes one new hire who shipped 40+ substantial pull requests within six weeks.

The study reports that cheap code generation moved the constraint to validation, the work of checking that code is correct. Deepgram responded by writing more tests, not fewer, and engineering shifted from writing code to defining behavior and reviewing results. An internal cohort analysis points the same way. It counted code that stayed in the codebase as durable and found that regular and power Claude users produced durable code at roughly 4–10x the rate of non-users, while the heaviest use drove about 9x higher churn. Deepgram therefore set higher test-coverage standards for Claude-generated code.

Kris Efland, Deepgram's VP of Engineering, expects agents to take on more than authoring. His forecast was: "The future is agents driving not just code authoring but infrastructure, deployment, testing, and support triage, with humans in the loop to defend product integrity as non-negotiable."

On what sets Claude apart, Efland pointed to the tools around the model: "The differentiator is the ecosystem with Claude Code, Cowork, MCP, skills, and subagents." MCP is the Model Context Protocol, which connects Claude Code to Deepgram's existing systems, and skills are reusable solutions that the company shares as `SKILL.md` files.